**What comes back from Get Workspace Member?**

Return type for the Claude API call that fetches a Workspace member? Object or list?

**Answer:** One object. The Claude API's Get Workspace Member endpoint, part of the beta organization endpoints, returns a `BetaWorkspaceMember` object. You call it as `GET /v1/organizations/workspaces/{workspace_id}/members/{user_id}`, and because the path names one Workspace and one User, the result describes that single member. A sample `BetaWorkspaceMember` returned with status 200 looks like this:

```json
{
  "type": "workspace_member",
  "user_id": "user_01WxYzAbCdEfGhJkMnPqRsTu",
  "workspace_id": "wrkspc_01AbCdEfGhJkLmNpQrStUvWx",
  "workspace_role": "workspace_admin"
}
```

The type name `BetaWorkspaceMember` differs from the value of the `type` field in the JSON, which the sample gives as `"workspace_member"`.